**Follow-up cleanup in a `limited` sandbox: just delete the keys?**

*Migration done. Leftover keys are ours plus one trusted org's. Delete and move on?*

Deleting is half of it. For a `limited` cloud sandbox in Claude Managed Agents (beta), the follow-up job has two parts:

1. **Move the remaining calls.** Any Claude API call that sandbox code still makes with a key from the session's organization (the one running the session) or from a trusted organization should leave the sandbox. If the agent needs the result during the session, use a narrow custom tool that your application runs and whose input it checks. A self-hosted worker runs on your own infrastructure, and calls such as saving vault credentials belong on your machine, CI, or servers.
2. **Remove those keys**, including any stored in a vault.